The activity type `org_security_control_attestation_updated` comes from the Compliance API Activity Feed on Claude Platform, and all five of Anthropic's sample Security posture attestation rules read it. Between them, the rules use seven more of its fields. `status` and `action` select cases such as `accepted_risk` or `lapsed`. `actor.type` and `actor.user_id` identify who or what made the change. `organization_uuid`, `id` and `created_at` serve the rule that counts one person's changes over time.